`validate-commit.sh`, the hook script of the example `code-quality` Claude Code plugin in Anthropic's plugin-dev plugin, loops over `CHANGED_FILES`, its list of staged code files, and picks a linter for each with a `case` statement. Files ending in `.js` or `.ts` go to ESLint, and `.py` files go to Pylint. Every file whose linter fails adds one to the `ISSUES` counter.

```bash
ISSUES=0

for file in $CHANGED_FILES; do
  case "$file" in
    *.js|*.ts)
      if ! npx eslint "$file" --quiet; then
        ISSUES=$((ISSUES + 1))
      fi
      ;;
    *.py)
      if ! python -m pylint "$file" --errors-only; then
        ISSUES=$((ISSUES + 1))
      fi
      ;;
  esac
done
```